**Looking up a single Zoom Phone call record**

Retrieving one call record from Zoom Phone depends on which identifier is at hand. A `callHistoryUuid` goes to GET `/phone/call_history/{callHistoryUuid}`, whose operation ID is `getCallPath`. A `callHistoryId` goes to GET `/phone/call_history_detail/{callHistoryId}` (`getCallHistoryDetail`). With a `callLogId`, use GET `/phone/call_logs/{callLogId}` (`getCallLogDetails`), and with a `callElementId`, GET `/phone/call_element/{callElementId}` (`getCallElement`). The Zoom plugin's Phone API reference in Anthropic's knowledge-work-plugins repository lists all four under Call Logs.